**Token charges started by an approval policy**

Some charges against a Claude organization's usage credits come from a policy file in a GitHub repository. When the policy starts a Code Review or a classifier run (a model's judgment on a question about the pull request, such as its risk), the tokens used are billed to the organization. The feature behind these charges is Claude Approvals, part of Claude Ship and in public beta on Team and Enterprise plans. Setting `mode: observe` doesn't avoid them, since reviews and classifier runs are billed in that mode too.